Cancellation in Model Context Protocol (MCP) revision 2026-07-28 is signaled differently by each transport binding. On stdio, a client abandons an in-flight request by sending a `notifications/cancelled` notification. On Streamable HTTP, the client abandons it by closing that request's response stream. Only the signal varies; the protocol-level cancellation rules are identical on every transport.